The version constraint `"~> 0.5.1"` and the address `"anthropics/anthropic"` are the two values that open a starter configuration for managing an Anthropic organization with Terraform. Both sit in an `anthropic` entry under `required_providers`, within the `terraform` block. This is how the README's getting-started example declares the Anthropic Terraform provider:

```hcl
terraform {
  required_providers {
    anthropic = {
      source  = "anthropics/anthropic"
      version = "~> 0.5.1"
    }
  }
}
```